**Ownership is proved, yet the bucket still can't be set**

Imagine an end customer who has already shown that the Google Cloud project containing their bucket belongs to them, while Anthropic's approval of that customer is outstanding. If the platform serving them Claude sets the bucket on their user profile now, the call fails with a 400 error. The reverse case, approved but with ownership unproved, fails the same way, and keys follow the same rule as buckets. This is expected behavior of the data controls API (beta) in Enterprise Frontier Safeguards, itself in beta, on Claude Models on Google Cloud (Google managed).